**Making Go bypass the module proxy in a Claude Code cloud session**

To get a stuck Go module downloading in a Claude Code cloud session, where the environment is Anthropic-hosted and network access is **Limited**, the goal is to make Go skip the Go module proxy. That takes two entries for the module's host, `go.example.com` for instance: one in the environment's **Allowed domains** field and one in Go's `GOPRIVATE` variable. Add a host only if you trust it, since `sum.golang.org` verification is skipped for every host that `GOPRIVATE` names.